Community Funding NZ, the All Too Human plugin that gives an AI access to New Zealand community grant funders, comes with three built-in prompts for common jobs. The first finds funders for a project. The second prepares an application by working through the funder's own questions. The third drafts the application in the funder's language. A user can also skip the prompts, ask in plain English, and let the AI call the tools it needs.